**Why did my fallback retry still pay for a cache write?**

There are two possible explanations when a retry of a refused Claude request goes through and the cache is still billed as a write. One is that the credit never applied because a check failed. The other is that it did apply, but the credit stops at what the first model had read from its cache. The fallback credit beta (`fallback-credit-2026-07-01`) tells them apart in `usage.fallback_credit.status`: the first case reads `not_applied` with a `reason` identifying the check, and the second reads `redeemed`.